A tax manager at a UK practice has a client call in the afternoon. The owner will want to know how the VAT return breaks down, roughly how much company tax to expect, whether a particular form is required, and which assets qualify for an allowance.

The UK tax prep features of the Dext connector for Claude match that agenda. Drawing on Dext, the bookkeeping automation platform, they provide four things: VAT return summaries with tax-code breakdowns, Corporation Tax estimates for an accounting period, P11D requirement checks, and assets eligible for Annual Investment Allowance. The manager asks Claude about each for that client, naming the accounting period for the Corporation Tax figure. That figure is an estimate. The connector is also read-only: it reads from Dext and connected accounting software and does not file returns.